Dana is a nurse applying for a charge position. She rehearses answers alone in front of a mirror, and her good ideas tend to arrive while she folds laundry, far from a keyboard.

Claude's voice mode, in which she speaks and Claude replies aloud, suits both problems. Practicing for interviews or important conversations through natural dialogue is one of its strong uses, and so is capturing ideas the moment they come. She starts it by tapping the sound wave symbol in the Claude app's text input field. It is also particularly useful for daily planning, with Claude briefing her on what's ahead while she gets ready; for learning new topics while commuting, exercising, or doing chores; and for thinking out loud to develop ideas when typing would slow her down.